A security reviewer has to sign off on a rollout and wants proof, from the machine itself, that Claude Code really starts its own processes through the company's start-up script.

Two built-in checks give her that. Inside a Claude Code session, `/status` has a Self-exec entry that shows the launch command resolved from `CLAUDE_CODE_PROCESS_WRAPPER` or the `processWrapper` setting, and it warns if the background service currently running doesn't match that command. From the shell, this prints the same information:

```bash
claude daemon status
```

The shell command is also the one to use after unsetting `CLAUDE_CODE_PROCESS_WRAPPER`, because `/status` stops showing the Self-exec entry at that point. The check is worth doing on every deployment: versions before v2.1.208 ignore the variable, and versions before v2.1.210 ignore `processWrapper` without reporting an error.